**Which PDF source types work for token counting: base64, URL, file?**

Only base64 works. The Claude API's token counting endpoint, `messages/count_tokens`, doesn't support `document` blocks whose source is `url` or `file`. Those two are valid in the Messages API, but the counting endpoint answers them with an `invalid_request_error`. To count such a PDF, encode its bytes as base64 and put the encoded string in the `data` field of a block like this:

```python
{
    "type": "document",
    "source": {
        "type": "base64",
        "media_type": "application/pdf",
        "data": pdf_base64,
    },
}
```

Here `pdf_base64` holds the encoded file. Encoding doesn't loosen any other rule, as a base64 PDF sent for counting has to meet the same PDF requirements that apply in the Messages API.